**Q: A friend told me Anthropic's researchers use Clio to read through people's chats. True?**

Not for research or aggregate product-usage analysis. In those uses, Clio (Anthropic's system for aggregated, privacy-preserving data analysis) gives Anthropic employees no access to raw user conversations or to customer-specific data. The system automatically anonymizes and aggregates information, and it extracts only general patterns and trends with private or sensitive details left out.

There is a separate case to know about. Anthropic uses a different version of Clio to improve its safety systems, and results from those safety-focused runs can be linked back to individual accounts. Strict access controls limit who can view those results to a small number of authorized staff.